A draft pull request, or one opened from a fork, gets no automatic review from Claude, even in a GitHub repository where the managed Code Review service is turned on. Automatic reviews skip those two cases. The review has to be requested by hand with a comment command, posted as a new top-level comment by someone with write, maintain, or admin permission on the repository. The basic command, which starts a single review, is `@claude review`.